After adding an advisor to its lesson-video scripting agents, an online cooking school sees every capped run refused with a 400 at creation. The lead agent's model has not changed, and the amount is a valid `"2000"` cents ($20.00).

The advisor's model is the place to look. A session budget in Claude Managed Agents is measured in list cost, which prices tokens at each served model's list price, so models without a list price cannot be budgeted. A budgeted create returns a 400 if the agent, or any roster agent including the advisor's model, uses an unpriced model. The school can put every agent on a priced model or create the session without a budget.

A related case arises mid-run. If a running budgeted session's usage comes to include an unpriced model, changing the budget is rejected. Removing it with `budget: null` is then the way to resume, and removal is permanent.